Moving a Safety Case tool from one platform to another means changing where it sends requests, along with its credentials. Code built for the Claude API targets `https://api.anthropic.com`. For Claude Models on Google Cloud (Anthropic managed), the address drops the workspace and ends in a path like `/v1/compliance/review/cases`. For Claude Platform on AWS, the choice of region doesn't affect the results, since every regional endpoint returns all regions' cases. The setting that differs in each case is the base URL of the beta Safety Cases API.